The `deposition-prep` skill, in the litigation-legal plugin of Anthropic's claude-for-legal repository, includes a rules-research instruction. Claude is told to research the deposition rules that apply to the forum and the witness type: FRCP 30 or the state equivalent, local rules, and the judge's standing orders on depositions. It must cite primary sources, and the skill says plainly, "Don't apply a one-size prep structure."